"Abort" appears to succeed in a hotel group's pricing tool: the request goes through without an error. The rate comparison report still shows as unfinished, though, and the code waiting for confirmation never returns. The run had already hit its spending cap.

This is how Claude Managed Agents (beta) treats a session paused at its session budget, shown as `budget_reached`. Normally a `user.interrupt` pauses the current outcome (a goal graded against a rubric), marks it `result: "interrupted"` and leaves the session `idle`. Sent during a budget pause, the interrupt is accepted and ignored. The outcome stays active and isn't marked `interrupted`.

The abort handler should check for `budget_reached` first and not wait for an `interrupted` result in that state. Replacing the job doesn't work there either, because a session paused at its budget accepts only settle events and answers a new `user.define_outcome` with a 400.